**Q: I'm the DBA, and the platform team wants a Postgres role for the Claude apps gateway. I was going to create the tables myself and grant read and write only. Will that do?**

That grant is too small. The Claude apps gateway applies its own schema migrations at boot and on every upgrade. Those migrations create its data tables, such as `kv`, `spend` and `admin_audit`, along with a `_migrations` table. Its database role therefore needs the rights to create and alter tables, and you don't need to build the tables by hand.

To keep that grant narrow, point the gateway at a database or schema that is dedicated to it. The create and alter rights then need to cover only that database or schema.